The team behind a crossword-construction app wants to inject new rules and swap tools partway through a puzzle session without losing the prompt cache. Their lead wants two answers first: which models allow it, and whether any of it is still beta.

Two Messages API features are involved. Mid-conversation system messages, which are `role` `"system"` entries appended to `messages`, are stable. Mid-conversation tool changes, which use `tool_addition` and `tool_removal` blocks, are in beta and need a beta header. One model list covers both:

- **Opus:** `claude-opus-4-8`, `claude-opus-5`, `claude-opus-5-5`, `claude-opus-5-6`
- **Sonnet:** `claude-sonnet-5-5`, `claude-sonnet-5-6`
- **Haiku:** `claude-haiku-5-5`
- **Fable:** `claude-fable-5`, `claude-fable-5-1`, `claude-fable-5-2`
- **Mythos:** `claude-mythos-5`, `claude-mythos-5-1`, `claude-mythos-5-2`

If the app runs on a model outside this list, the team can migrate to a listed one or keep instructions in the top-level `system` field.